**Wait until compaction has finished**

Holding an effort switch and an added tool until just after the first compaction brought triage-agent sessions on Claude Sonnet 5 to $0.75 USD, with a summarization pass costing $0.04 USD. Anthropic's August 2026 measurements, using the 5-minute prompt cache at list prices, also covered an earlier placement: $0.92 USD per session and $0.21 USD for the pass, because 81,000 tokens of context were written to the cache and not read. That more expensive placement was the request that triggers compaction.